A terminal program that prints Claude's prose and its tool arguments live has to tell the two apart in one stream. With the Anthropic Python SDK for the Claude API, the distinction is `event.type`. Prose comes in `"text"` events and is read from `event.text`. Pieces of a tool input, which show up without delay under eager input streaming (`"eager_input_streaming": True` on the tool), come in `"input_json"` events and are read from `event.partial_json`.

```python
with client.messages.stream(
    model="claude-opus-5-6",
    max_tokens=64000,
    tools=tools,
    messages=messages,
) as stream:
    for event in stream:
        if event.type == "input_json":
            print(event.partial_json, end="", flush=True)
        elif event.type == "text":
            print(event.text, end="", flush=True)
```